A pull request for a subtitle-correction service still carried a comment reading "TODO: describe every input field so Claude can open and change files." The reviewer deleted it, because Claude Platform already has a ready-made tool for this job.

The text editor tool lets Claude view, create and edit text files, and Anthropic defines its schema, meaning the description of its commands and inputs. A developer switches it on by adding one entry to the `tools` list of a Messages API request. In Python:

```python
tools=[
    {
        "type": "text_editor_20250728",
        "name": "str_replace_based_edit_tool",
        "max_characters": 10000,
    }
]
```

The `type` selects the tool version, and the `name` is `str_replace_based_edit_tool`. The third key is optional: `max_characters` controls truncation when large files are viewed, and it is compatible only with `text_editor_20250728` and later versions. The subtitle service still runs each command itself, since the tool is client-side.